An admin reviewing what Claude did in shared channels has two places to look. The logs of each connected system show Claude's actions, since it works through service accounts of its own. Separately, there is a record of all routines, memory writes and network calls carried out with agent credentials, which is the audit side of Anthropic's Claude Tag.